**Removing a background or drawing a logo with Claude**

Removing the background from a product shot is an edit, and drawing a new logo image is generation. Claude Sonnet 5.6 can do neither, nor can any other Claude model manipulate or create images. It can look at the product shot and describe it, or analyze how two logo drafts differ. The division exists because Claude is an image understanding model only.